Intuit Accountant Suite's listing in the Claude marketplace points one group of readers elsewhere. It closes with the lines "Running a small business? Use Intuit QuickBooks instead." The Accountant Suite plugin is described in terms of client books, firm permissions and switching between clients, while small business operators are sent to Intuit QuickBooks.